Kwame is writing an onboarding sheet for two new hires at his digital agency. He wants a list of every ready-made analytics task they can use in Claude through the plugin the team has picked, spelled exactly right.

The plugin is Google Analytics Skills by PaidSync.ai, from the Claude marketplace, and it includes six skills for Google Analytics 4 (GA4):

- `ga4-key-events-check` checks that key events count real results.
- `ga4-paid-traffic-quality` finds paid traffic that GA4 shows as wasted.
- `ga4-property-audit` audits a property end to end.
- `ga4-results-recap` writes a plain recap for a week, month or quarter.
- `ga4-tracking-fix` fixes setup problems found in an audit, one approved change at a time.
- `ga4-traffic-drop-diagnosis` finds why sessions, users or key events dropped.

All six names begin with `ga4-`, and they ship alongside the bundled Paidsync connector.